**Q: I want to show users which pages Claude's web search turned up. Where in the response do I find them?**

Look for the `web_search_tool_result` blocks. Every search that the web search tool runs adds one of these blocks to the Messages API response. The block holds the list of results that search returned, and each result has a `title` and a `url`, which is what you need for a list of links.

A request with several searches produces several such blocks, so go through all of them instead of stopping at the first. Claude's written answer is separate and can be spread over multiple text blocks, which you join to get the full reply.